At a design agency, the IT administrator, Hana, hears the same complaint weekly. An MCP server asks for a username in Claude Code, staff type `alice`, and the server wants `alice@example.com`. Reminder messages haven't helped.

Claude Code's `ElicitationResult` hook can rewrite the value. It runs after the user answers an elicitation (an MCP server's request for input) and before the server gets the answer. The hook exits 0 and returns `"action": "accept"` with new values in `content`:

```json
{
  "hookSpecificOutput": {
    "hookEventName": "ElicitationResult",
    "action": "accept",
    "content": {
      "username": "alice@example.com"
    }
  }
}
```

The `content` object replaces all the user's values, so if the form has other fields, Hana must copy them in too or the server won't receive them. She should return `accept` only when the input's `action` was `accept`, since the hook also runs on declines and cancels.